An electric vehicle charging network has a Slack channel for its driver app. Engineers there want Claude to commit changes to the app's code and to consult the charger protocol documentation, but the documentation must stay untouched. They assume this takes two separate setups.

One Claude Tag Bundle handles both. A Bundle gives Claude access to GitHub repositories wherever it is attached in Slack, and it carries two lists: a write access list and a read-only list. Write access includes reading, so the app repository goes on the write list alone. The lists can't overlap.

```json
{
  "repositories": ["acme/driver-app"],
  "read_only_repositories": ["acme/protocol-docs"]
}
```

The lists can be edited in claude.ai or through the Claude Tag API, a beta for Claude Enterprise organizations only (beta header `experimental-claude-tag-2026-10-21`). If a different Bundle in the same channel grants write access to the documentation repository, Claude can still write to it there.